**Q: I want `@` mentions in Claude Code to pass along paths only, not contents. I set `CLAUDE_CODE_DISABLE_FILE_MENTIONS` in our project settings and nothing changed. What's wrong?**

The variable is right, but the location isn't: Claude Code ignores it in project and local settings. Set it to `1` in your shell, or in the `env` block of user settings or managed settings:

```bash
CLAUDE_CODE_DISABLE_FILE_MENTIONS=1 claude
```

Check your version too, since it requires Claude Code v2.1.299 or later. Once it takes effect, `@` references stop including file contents and directory listings. Claude gets the paths you referenced, together with a note to read them using its file tools.